**Why error handling alone misses some disconnects**

Retry code that triggers only on exceptions will not catch every lost connection in Claude Managed Agents. Consider a session with async tools in which one lengthy data import is the only thing running. Minutes go by and no event is produced. The server may then finish the connection normally, with nothing flagged as a failure, while the import is still under way. What the client has met is a server-ended event stream, which can follow several minutes with no event and calls for a reconnect.